**Questions and answers for developers extending Claude for Financial Services**

*Under what license is the code published?* The anthropics/financial-services repository, Anthropic's set of reference finance agents, skills and data connectors, uses the Apache License 2.0.

*What is the contribution route?* Fork, edit and open a pull request. The files are markdown and YAML.

*What does a new agent require?* It needs a plugin directory at `plugins/agent-plugins/<slug>/` holding `agents/<slug>.md` and `skills/`. It also needs a matching `managed-agent-cookbooks/<slug>/` directory, where wrappers for headless deployment through the Claude Managed Agents API are kept.

*Can Office files be created in Managed Agent mode?* Yes. The financial-analysis plugin includes pptx-author, which produces a `.pptx` file headlessly, and xlsx-author, which does the same for a `.xlsx` file. Neither skill has a slash command.

*Where does a new skill belong?* It goes under `plugins/vertical-plugins/<vertical>/skills/`. Agents carry bundled copies of the skills they use, so a sync script then propagates the skill to any agent that bundles it.

*Which commands should be run, and when?* The sync script follows the addition of a skill, and the check script comes before a push:

```bash
python3 scripts/sync-agent-skills.py
python3 scripts/check.py
```

*What does the check cover?* Every manifest is linted and all cross-file references are verified to resolve. The run fails when a bundled skill has drifted from its vertical source.